**Q: I spent years on decision-tree bots and always assumed an LLM could only chat. Can a support agent on the Claude API actually do anything?**

It can. Client-side tool use lets a Claude customer support agent take actions and retrieve information dynamically, which goes beyond answering from fixed prompt text. "Client-side" means that Claude specifies which tool to use and with what arguments, and your application runs it.

Begin by writing down the external tools or APIs that the prompt should use. Anthropic's customer support agent guide, whose Python example runs on `claude-opus-5-6`, keeps that list to a single item for its car insurance chatbot: a tool named `get_quote` that calculates a monthly premium from the vehicle's make, model, year and mileage plus the primary driver's age.